A team receiving $260 USD a month in Claude API credits that adds one Premium seat sees $360 USD in the following billing month, with the current month's amount unchanged. Reductions lag too, since a removed seat remains until renewal and only afterward might the amount drop. These timings belong to the Claude Team plan's pooled credit, which never exceeds $500 USD.